Priya works in records management, and a colleague has asked her to pull the exact content of one particular published revision of something an employee built as an Artifact. She knows which Artifact it is and which revision she wants, but she is unsure how to address both in one request.

Anthropic's Compliance API has an endpoint for this, Download Code Artifact Version Content. It streams the content of a single version of an Artifact as the response body. The URL carries two path parameters, both strings: `artifact_id` names the Artifact, and `version_id` names the version within it.

```
GET /v1/compliance/apps/code/artifacts/{artifact_id}/versions/{version_id}
```

Priya fills in both placeholders and sends a GET request. If she receives a `404`, one possible cause is that the version is no longer kept, since older versions are dropped as new ones are published.